`resource_links`, the list of files that a backgrounded MCP tool call returned by reference, is not a field of the Python Agent SDK's `TaskNotificationMessage` dataclass. It lives in the `data` dict that the message inherits from `SystemMessage`. The Claude Code CLI omits the key in two cases: the result had no links, or the task was not an MCP tool call. It needs Python Agent SDK 0.2.150 or later and Claude Code v2.1.257 or later.

```python
links = message.data.get("resource_links")
```